# Giving Claude database tools through a plugin

Rosa, a backend developer, wrote a Node script that exposes her team's database as tools. She wants it to ship inside the team's Claude Code plugin so that nobody has to wire it up by hand.

An MCP server, which gives Claude tools from an external system, fits this need. A Claude Code plugin declares its MCP servers in `.mcp.json` at the plugin root, under an `mcpServers` key:

```json
{
  "mcpServers": {
    "db": {
      "command": "node",
      "args": ["${CLAUDE_PLUGIN_ROOT}/server.js"]
    }
  }
}
```

This entry starts a local server from `server.js`, a script stored inside the plugin. Rosa runs `/reload-plugins` in her session so Claude Code loads the new component. Her plugin is called `my-plugin` and the server key is `db`, so the `/mcp` list shows the server as `plugin:my-plugin:db`.